# Decision Guide: Do You Need to Sign In to Use Parallel Search?

The Parallel Search plugin in the Claude marketplace splits its features into those that work without a Parallel account and those that require sign-in. The right choice depends on the task.

**If you need Search, Fetch, Decisions or fast image search,** no Parallel account is required. These four features work without one, although usage limits apply.

**If you need Research or advanced image search,** you must sign in.

**If you want to track changes on the web over time,** sign-in is required as well. The plugin's web monitoring feature exists for this purpose, and it has four tools: `web_monitor_create`, `web_monitor_list`, `web_monitor_events` and `web_monitor_cancel`.

**If cost affects the decision,** two billing rules from the marketplace listing matter. Calls made while signed in are charged at Parallel's API rates once any included usage has been used up. Monitoring has a further rule: each scheduled run of a monitor is billed.

**If you want to search specialized sources,** the listing names this as another ability of the plugin, alongside monitoring.

One condition applies across all of these cases. Which tools are available varies by account and by client, so check what your own setup offers before you plan work around a particular tool.